**Opening the Claude Desktop menu from the keyboard on GNOME**

GNOME users who switch keyboard layouts with Alt+Shift used to bring up Claude Desktop's application menu in the process. Release v4.4212.0, dated 2026-10-29, ended that by removing the behavior where a lone press of Alt opened the menu. Anyone on GNOME who wants the menu from the keyboard on that version can press F10.